# Troubleshooting: "Sign-in for `<server-name>` timed out." in Claude Desktop on 3P

**Symptom.** A user of Claude Desktop on 3P (third-party) tries to sign in to a remote MCP server that a plugin provides, and the app reports "Sign-in for `<server-name>` timed out."

**Meaning.** The sign-in depends on a `claude://` link reaching Claude Desktop. If that link doesn't arrive within five minutes, the sign-in times out. Look for whatever blocked the link. The two causes below are examples of what to check.

**Cause 1: the browser doesn't open the link.** A browser policy may block `claude://` links, or the user may not have let the browser open Claude Desktop. Microsoft Edge illustrates both sides:

| Edge policy entry | Effect on the link |
| - | - |
| `URLBlocklist` with an entry such as `claude://*` | Blocks it |
| `AutoLaunchProtocolsFromOrigins` with the protocol `claude` and the authorization server's origin | Opens it without asking the user |

**Cause 2: the consent page blocks the link.** Inspect the headers on the authorization server's consent page. The server, or a proxy in front of it, may send a `Content-Security-Policy` header whose `form-action` directive doesn't allow `claude:`. In that case the browser can block the link and show no error, so a clean-looking browser window doesn't rule this cause out.